**Q: I've done demand planning for years and every tool defines "accuracy" a bit differently. How does the TrueGradient Planning Analysis plugin calculate it, and can it tell me if we keep overshooting?**

Accuracy percentages in the TrueGradient Planning Analysis plugin for Claude are computed as 1 − WMAPE, where WMAPE is weighted mean absolute percentage error. The skill responsible is `truegradient-forecast-accuracy`. According to the plugin's listing, it measures TrueGradient forecast accuracy, bias or error trend over past months.

Overshooting falls within its scope as well. The skill reports whether the forecast systematically over-forecasts or under-forecasts, so a question such as "have our forecasts been running consistently high in recent months?" is the kind it is built to answer.